# Worked example: getting a review to run in Claude Code on macOS

Priya uses Claude Code 2.1.285 (released September 29, 2026) on a Mac and wants `/ultrareview` to review her local repository, which the command uploads.

**Attempt 1: git is too old.** Her git predates 2.31. On macOS and Linux, this release made git 2.31 or newer a requirement for uploading a local repository, so she upgrades.

**Attempt 2: the checkout is refused.** She had cloned with `--separate-git-dir`. Version 2.1.285 began refusing such checkouts, where it had previously uploaded them by an older method. She clones again without that flag.

**Attempt 3: the upload goes through.** Her new clone is partial, made with `--filter`. On git 2.31 or newer, `/ultrareview` sends a partial clone as a working-tree snapshot. Symbolic refs are left out of the upload. Had her current branch itself been a symbolic ref, the checkout would have been refused with an explanation.

**A setting that did not block her.** `disableWorkflows` is on, but her machine's administrator did not set it. The release changed `/ultrareview`, along with Code Review's pull request reviews, to run in that situation. Both stay blocked only when the administrator of the machine running the review set `disableWorkflows` by MDM (device management) or in the managed-settings file.

**A quicker check in the editor.** While fixing the findings in VS Code, she asks Claude in the panel which errors remain. The extension's on-demand diagnostics tool, added in the same release, lets Claude read the current errors and warnings in the Problems panel at any moment. It is not limited to the moment right after Claude edits a file.